**Q: I thought Trusted Devices was an Enterprise-only admin feature. I'm on Max. Can I get it for my own Remote Control sessions?**

You can. Trusted Devices, which requires a verified device before you view or steer Claude Code Remote Control sessions from claude.ai, the Claude mobile apps, or Claude Desktop, is available on Pro, Max, Ultra, Team, and Enterprise plans. It starts out off by default.

Who turns it on depends on the plan:

- **Pro, Max, and Ultra**: you enable **Require trusted devices** yourself in your settings, on the Cowork or Account page, and it applies to you alone.
- **Team and Enterprise**: an Owner turns it on for the organization, and it then applies to each member.